**Q: I manage my tools with Homebrew at home and WinGet on my Windows machine at work. Can I install Claude Code through those, and what are the exact package names?**

Both are supported. With Homebrew, on macOS or Linux, Claude Code is installed as a cask named `claude-code`:

```bash
brew install --cask claude-code
```

With WinGet, on Windows, the identifier is `Anthropic.ClaudeCode`:

```powershell
winget install Anthropic.ClaudeCode
```

The README of anthropics/claude-code lists these two methods alongside the install scripts that it marks as recommended: `curl -fsSL https://claude.ai/install.sh | bash` for macOS and Linux, and `irm https://claude.ai/install.ps1 | iex` for Windows. Of the five methods shown there, only npm is marked deprecated.